**Splitting an AWS bill by developer**

Every month, Henrik on the platform team rebuilds a spreadsheet by hand to estimate how much each engineer's Claude usage added to the AWS bill. To complicate things, the role he wants his gateway to use lives in a different AWS account.

If his organization runs the Claude apps gateway with a `mantle` upstream (an upstream is a backend that the gateway calls), the option to use is `assume_role`. Claude Code 2.1.318 (November 4, 2026) added `assume_role` on the gateway's `mantle` upstreams for two purposes: using a role in another AWS account, and per-developer AWS cost attribution.

Both match Henrik's situation. He sets `assume_role` on the `mantle` upstream to reach the role in the other account, and the same option supports attributing AWS costs to individual developers. The 2.1.318 addition applied specifically to upstreams of the `mantle` kind.